After shipping several interactive dashboards for chat assistants, Karthik, a software architect, has opinions about where this whole approach should go next. Nothing is broken and he has no single fix to request, so a bug report feels like the wrong format.

His dashboards use MCP Apps, the actively developed Model Context Protocol (MCP) extension for building interactive UI applications. Its GitHub repository, `modelcontextprotocol/ext-apps`, offers two feedback channels. Broader discussions about the extension's direction take place in GitHub Discussions at https://github.com/modelcontextprotocol/ext-apps/discussions, which is where Karthik should join the conversation. Specific problems and ideas for improvements go to the issue tracker at https://github.com/modelcontextprotocol/ext-apps/issues, so if his thinking later narrows to one concrete improvement, he would open an issue for it there.